The `--worktree` flag provides session isolation in the Claude Code CLI, and the Claude Desktop Code tab has a matching ability to run a session in its own worktree. Running multiple sessions also looks different in each interface. With the CLI, each session takes a separate terminal. In Desktop, the sessions appear as sidebar tabs.